**Who is PocketSmith? I saw the name in the Claude marketplace and had never heard of it.**

PocketSmith is the personal finance software behind the PocketSmith Complete Access connector, which links Claude to a user's PocketSmith data. In its Claude marketplace listing, the company calls itself a leading personal finance software "trusted by over 380,000 users in 190 countries." It refers to the people it serves as "Household CFOs" and says it helps them take control of their money and achieve their financial goals. The features it highlights are forecasting, multi-currency support and flexible budgeting tools. The user count and the "leading" label are PocketSmith's own claims about itself.